Two days before a spring sale, a bike shop's marketing lead needs an announcement written for several channels and timed for Friday. She also wants a way to stop the send if a shipment arrives late and restart it afterward.

The campaign features of the Attentive MCP server cover each part. The server connects an Attentive account to Claude and other AI assistants. Its Claude marketplace listing says users can create campaigns and message groups, write SMS, RCS, push and email content, and schedule, pause or resume sends.

She describes the sale in plain language, schedules the send, and can pause and later resume it. Which of the four channels she can use depends on her Attentive account and enabled capabilities. The server also instructs the assistant to request her confirmation before creating content or scheduling the send.